A Go service for a restaurant supply company reconnects to its ordering agent and finds unanswered calls on a thread that sits idle after running out of retries. The developer is about to run those supplier lookups and send results.

Those calls should be dropped from the pending list. In a Claude Managed Agents session with async tools (beta, header `managed-agents-2026-04-01`), a reconnecting client drops each call that an idle thread made if that thread's latest `session.thread_status_idle` event has `retries_exhausted`. The server closes those calls when the thread next runs. To tell which thread an idle event belongs to, match on `session_thread_id`. In Go and C# the field is `SessionThreadID`, in Java it is `sessionThreadId`, and in PHP it is `sessionThreadID`. Only the thread's latest idle event counts for this check.